### Read-only peek at one profile

*"Nervous about breaking things here! I set up an extra `ant` profile called `other-ws` weeks ago for a second Claude Console workspace, and I just want to look at it. Which command is safe for that?"*

Use `ant profile get` and name the profile with `--profile`:

```bash
ant profile get --profile other-ws
```

That inspects the profile and leaves it as it was. Editing is the job of a different subcommand, `ant profile set`, so a `get` won't alter anything. If you can't recall the exact name you gave it, run `ant profile list` first. For the separate question of which profile and workspace the CLI currently treats as active, run `ant auth status`.